An estimating tool for a roofing contractor does two things in one session: its agent delegates supplier questions to a few subagents, and it starts a large job that prices every house in a subdivision. The developer worries that the large job will use up the room that the subagents need.

Self-hosted Claude Managed Agents counts the two groups apart. The large job is a dynamic workflow run, and the agents of a session's runs count toward `workflows.max_live_threads`, which defaults to `128` at once. They don't count toward `limits.max_live_subagent_threads`, the cap on subagent threads per session, which defaults to `25`. Raising the subagent cap therefore does nothing for the pricing job.

With `store.backend: postgres`, there is a further separation. `scheduler.max_concurrent_turns` (default `128`) limits the turns that one server runs at once, and workflow agents have their own limit of the same size.